No separate request type exists for rebuilding a lost message thread (beta `message-threads-2026-08-12`, the Claude Messages API's short-lived server copy of a conversation). Code that sends `thread` itself recovers by doing what it did on turn one: the full conversation with `thread={"type": "create"}`. To remember which of the two just happened, the Python pattern looks at whether an earlier response id was on hand when the create succeeded:

```python
replayed = previous_id is not None  # after a successful create
replayed = False                    # after a successful continue
```

That boolean is the `replayed` flag.